Lucía, a product manager at an online bookshop, prototyped a gift-wrapping step by chatting with Claude on the web. Her engineer, Sam, now has to make it real. She is drafting a long document that describes every screen for him.

A link does the job, because Claude Code can open a prototype made in Claude Design. Since Lucía designed it somewhere other than Claude Code, the handoff has two parts. First, she opens Share and gives Sam edit access to the design; edit is the level to choose here, rather than view or comment. Second, Sam starts Claude Code inside the shop's repository, pastes the design's link and asks Claude to implement it. He builds from the actual artboards and the components in them.